Subscribers usually open a video streaming service's support chat when playback has failed, so many begin irritated. The team wants to know whether its Claude chatbot leaves them feeling better or worse, and reading transcripts by hand gives only impressions.

Two business-impact metrics for a Claude support chatbot address customer experience. Sentiment maintenance assesses whether Claude keeps or improves customer sentiment over the conversation. Run sentiment analysis tools at the beginning and at the end of each conversation, then compare the readings. Aim for maintained or improved sentiment in 90 percent of interactions.

The customer satisfaction score (CSAT) measures how satisfied customers are with the chatbot interaction, and it is usually collected through post-interaction surveys. Aim for 4 out of 5 or higher. The streaming team can add the two sentiment readings to its logs and a short survey after each chat.